Every request from one developer identifies itself as Claude Code, yet Dmitri, the platform lead at a small bank's tooling team, still suspects a copied token. He knows that a program can send the same `user_agent` value that Claude Code sends.

Claude apps gateway records two more clues in the same `inference` audit events, the JSON records that the gateway writes for requests it serves through an upstream:

* `client_ip`: an address that is unusual for this developer can point to another program.
* `request_id_from_client`: a value of `true` can point to another program, because the gateway generates the request ID for requests from Claude Code and Claude Desktop.

Dmitri filters the developer's events for both fields. They are indicators and not proof, since the gateway can't verify which program is signing in.